**`CLAUDE_CODE_AUTO_MODE_SERVER`**

`CLAUDE_CODE_AUTO_MODE_SERVER=1` turns on server-side classifier review, in which the server checks auto mode actions as part of the session's model requests, for a Claude Code session that doesn't have it yet. This applies on a direct connection to the Anthropic API, where the variable requires Claude Code v2.1.281 or later. It won't turn review on if `CLAUDE_CODE_DISABLE_EXPERIMENTAL_BETAS=1` is keeping it off.

```bash
CLAUDE_CODE_AUTO_MODE_SERVER=1 claude
```